A greeting-card startup uses Claude to turn its English holiday messages into versions for customers in Japan and Brazil. The developer treats the job as swapping words, and local reviewers point out that the occasions and level of formality don't match what their customers expect.

Cultural context belongs among the best practices for multilingual work with Claude, because effective communication often takes cultural and regional awareness beyond pure translation. For this product, the developer can describe the audience in the prompt: the country, the occasion and the relationship between sender and recipient. He should also name the input and output languages explicitly, for example English and Portuguese (Brazil).

Anthropic's general prompt engineering guidance applies as well. The techniques that it describes for prompting Claude can further raise the quality of multilingual output.